**Free help for a startup building a child safety program**

Startups and small to mid-sized platforms building on Anthropic's API can get no-cost help with a child safety program. The help includes program templates, assistance weighing and accessing detection options, and insight into regulatory requirements worldwide. It also covers child sexual abuse material (CSAM) detection, reporting to the National Center for Missing & Exploited Children (NCMEC), and emerging risks like AI-generated harms and financial sextortion. All of this comes through Pathways, run by the Tech Coalition, an industry alliance against online child sexual exploitation and abuse that counts Anthropic as a member. Its team can be asked for an initial consultation.